An engineering lead at a music school is onboarding a new hire who will maintain the school's Mac app for video lessons. The new hire has opened Zoom's class reference, found it very long, and asks which parts to study first.

A short answer appears in the partner-built Zoom plugin for Claude, in the anthropics/knowledge-work-plugins repository. Its macOS reference map for the Zoom Video SDK, whose crawl summary counts 242 reference pages crawled, names four API areas to focus on. The first is session context and lifecycle. Next come the video, audio and share helpers. The third area is delegate/event callback contracts, and the last is chat/command and auxiliary helpers.

The lead turns those four areas into the reading plan, so the new hire works through the reference by topic and does not have to start with all 242 pages at once.